The Slack plugin, which connects Claude Cowork to a Slack workspace, has several key capabilities named in its marketplace listing. It generates channel summaries and digests, and it surfaces discussions. On the writing side, it drafts announcements and standups, and it composes and edits messages to be sent to Slack.